**Writing the on-call runbook: after a Claude batch ends with some requests unsuccessful, what should the engineer do for each kind?**

Sort them by the result's `type`, and for errors by the API error's `type`. In the Message Batches API, an `"errored"` result whose error type is `invalid_request_error` is a validation failure, so the engineer fixes the request before retrying it. An `"errored"` result with any other error type is handled as a server error and is safe to retry. An `"expired"` result is resubmitted. In TypeScript, the outcome is at `result.result.type` and the error type is at `result.result.error.error.type`. Have the runbook record `result.custom_id` for each case, since that identifier points back to the original request.